**`anthropic-beta: managed-agents-2026-04-01` on Create Environment**

`anthropic-beta: managed-agents-2026-04-01` is the beta header sent in the example calls to Create Environment (`POST /v1/environments`), which is a beta endpoint. The examples pair it with `anthropic-version: 2026-10-21`. Both values stay the same whether the call goes to the Claude API, to Claude Platform on AWS, or to Google Cloud (Anthropic managed).

```bash
-H 'anthropic-version: 2026-10-21' \
-H 'anthropic-beta: managed-agents-2026-04-01'
```